**What to store: persistence for client-side compaction on Claude Mythos 5.1**

Claude Mythos 5.1 has preserved thinking, which means the Claude API accepts a replayed `thinking` block only when it matches the conversation that produced it. A harness that compacts on the client and keeps recent turns verbatim must send those turns without thinking. Four pieces of stored state support that.

**A compaction marker.** Some harnesses keep the full transcript, thinking included, and derive the compacted version before each request. Such a harness needs a recorded marker of the compaction boundary. With it, the derivation strips the same assistant turns on every request and after a restart.

**A record of each forced strip.** When a 400 leads to a strip-and-retry, write down that the strip happened. Later requests then send the stripped history and not the blocks that were refused. The record also keeps removed blocks out for good, which matters because reinserting one invalidates the thinking produced in its absence.

**Enough of the transcript to see an open tool round.** The compactor must be able to tell whether the latest assistant turn has a `tool_use` with no `tool_result` yet. If it does, compaction waits, and that turn goes back to the API with its thinking intact.

**A count of compactions per conversation.** This one is for your own accounting. Under a rolling keep-last-N scheme, the retained turns lose their thinking again at each compaction, so the price is paid every time the window rolls. Measure that strip against `drop_block`, the setting that drops the mismatched reasoning and keeps serving the request, before settling on either.